Simulating a terminal click on a `Button` rendered in a Claude Code mod test takes one call:

```ts
$.ui.press({ plugin, key })
```

Observing a dispatch in progress, before its answer arrives, takes three steps. First the dispatch is started without being awaited. Next comes a wait that leaves the clock at its current time, and after that the test inspects what has happened. The waiting step in the middle is `await clock.settle()`.